An AWS customer who wants Managed Agents for Claude Commerce Agents will not find it on Bedrock, since Managed Agents has no Bedrock variant. The repository's deployment guide points instead to a service that exposes the same `/v1` endpoints with AWS authentication, an `anthropic-workspace-id` header, and first-party model ids: Claude Platform on AWS. The repository's own deploy script does not supply that authentication or that header, so the guide directs such deployments to the platform's own guide.